# Pairing session: two engineers read a stop reason

*A new hire is reviewing Claude API logs from an agent that has web fetch (a server tool, executed by the API) and a shell tool (a client tool, executed by the team's code).*

**Mina:** This response has a `server_tool_use` block and no result. I assumed it was paused, but `stop_reason` says `tool_use`.

**Dev:** Look one block down. A client `tool_use` is waiting on us. Whenever Claude stops to call our tools the reason is `tool_use`, unrun server call or not. You never get `pause_turn` with a client call outstanding.

**Mina:** So both stop reasons can leave a server call that hasn't run?

**Dev:** Yes, and they resume differently. After `pause_turn` we re-send the assistant content as-is. After `tool_use` we send the response back along with a new user message containing our `tool_result` blocks. One caveat: if a request enables Resumable Messages, which are in beta, a paused response is continued with its resumption token.

**Mina:** Who triggers the fetch?

**Dev:** The API. In either case it runs the pending server tool at the start of the next request.

**Mina:** Do we need a separate handler for turns that aren't mixed?

**Dev:** The mixed-turn handler covers them. A turn with only client calls follows the same `tool_result` path. A turn with only server calls normally arrives with its results already in place, so we owe it no `tool_result` blocks. The exception to "nothing to do" is a server-only turn that comes back suspended, for instance with `pause_turn`, and that one we re-send unchanged.